**Claude Desktop 20.10192.0 and slow-starting MCP servers**

Claude Desktop 20.10192.0 or later can send the first message of a new SSH remote session without an MCP server that takes more than about five seconds to start. That server's tools aren't lost: Claude can use them in a later message, once the server has connected. The behavior has two exceptions. Where tool search is off, and in versions earlier than 20.10192.0, the first message waits up to about 30 seconds for such a server.